Reconciliation gaps from TRES Finance, the differences between ledger and on-chain balances, are meant to reach the user as a standalone `.html` file every time, delivered through `present_files`. An inline widget is ruled out as a fallback. How the dashboard should look is set down in a reference file, `references/html-template-notes.md`, which Claude is instructed to read for details such as fonts, colors and column widths. These display instructions form Step 3 of `tres-recon-gaps`, a skill in the TRES Finance plugin for Claude Code.